**If a subagent starts a long MCP job in a cloud session, who gets the result: the subagent or the main conversation?**

It depends on how long the job takes. In Claude Code cloud sessions and claude.ai chats that have MCP tasks (long jobs that an MCP server runs itself), a subagent's tool call can become a task, provided that the main conversation started the subagent and it isn't a fork. The subagent receives the result if the task ends within two minutes. When the task runs longer than that, the result goes to the main conversation. Terminal sessions differ: there, when a subagent's call becomes a task, the subagent waits for the result.